# How `limited` networking decides what a Managed Agents sandbox can reach

Claude Managed Agents (beta, header `managed-agents-2026-04-01`) runs each session in an isolated sandbox, and an environment is the reusable configuration for that sandbox. In a `type: cloud` environment, `limited` networking restricts outbound traffic, and three fields determine what gets through.

The first field, `allowed_hosts`, is your own list of reachable hosts. Each entry is either a bare hostname or a wildcard pattern such as `*.example.com`. An entry carries no URL scheme, no port and no path, so you write `api.example.com` rather than a full URL.

Matching is literal. A bare hostname covers exactly one host, which means `example.com` does not admit `www.example.com`. A wildcard works the other way around: `*.example.com` covers every subdomain of `example.com` and leaves out `example.com` itself. Reaching a domain and all of its subdomains therefore takes two entries.

The other two fields are switches that add access on top of the list, and both default to `false`. Setting `allow_mcp_servers` to `true` opens the endpoints of the MCP servers configured on the agent. Setting `allow_package_managers` to `true` opens a set of public package registries and code hosts. Anthropic maintains that set and can change it.

This Python SDK call uses all three fields:

```python
environment = client.beta.environments.create(
    name="api-access",
    config={
        "type": "cloud",
        "networking": {
            "type": "limited",
            "allowed_hosts": ["example.com", "*.example.com"],
            "allow_mcp_servers": True,
            "allow_package_managers": True,
        },
    },
)
```

Sessions that use this environment can reach `example.com`, its subdomains, the agent's MCP server endpoints and the package manager hosts.